**Revoke API Key (Anthropic beta Organization API)**

Revoke API Key turns an API key off for good. It belongs to Anthropic's beta Organization API and is called with the key's ID in the path:

```
POST /v1/organizations/api_keys/{api_key_id}/revoke
```

Revocation can't be undone. That sets it apart from Disable API Key in the same API, which only keeps a key off until it is enabled again.